**Calling List Review Notices with curl**

List Review Notices, in the Claude API's beta Compliance API, is a GET request to `https://api.anthropic.com/v1/compliance/review/notices`. The basic curl call sends two headers: `anthropic-version` with the value `2026-10-21`, and `Authorization` with the API key as a Bearer token read from `$ANTHROPIC_API_KEY`. An Admin API key with the `read:compliance_review_cases` scope can make this call.

```bash
curl https://api.anthropic.com/v1/compliance/review/notices \
    -H 'anthropic-version: 2026-10-21' \
    -H "Authorization: Bearer $ANTHROPIC_API_KEY"
```